**Choosing a worker when Claude comes through Google Cloud**

A travel booking company uses Claude Models on Google Cloud (Anthropic managed). A developer there is building an itinerary agent that should run its tools on company machines. She is about to copy a colleague's Python example that uses `EnvironmentWorker` from the Anthropic SDK.

She should take a different route. In Claude Managed Agents self-hosted sandboxes (beta), a worker is the process that claims sessions from the queue. Users of Claude Models on Google Cloud (Anthropic managed) implement their own worker instead of using the `ant` CLI worker or an SDK worker.

Implementing one means calling the Environments Work endpoints directly. Among other duties, her worker acknowledges each work item, sends heartbeats, downloads the agent's skills, runs the tool calls that the permission policy allows, returns results, and stops the item. The SDK worker source in Python, TypeScript, or Go remains useful to her as a reference.